A new hire on a grocery-delivery team is asked to "set up the safety reviews for the substitution agent." He can start a review, but he can't add his agent to the list or clear a flag that looks harmless, and he suspects a bug.

His account has the `developer` role on the team's self-hosted Claude Managed Agents server, and this is how risk detection, the session-review feature, divides access:

| Action | `admin` | `developer` or `user` |
| --- | --- | --- |
| Run a check | Yes | Yes |
| Turn risk detection on or off | Yes | No |
| Select agents | Yes | No |
| Dismiss a session | Yes | No |
| See what a check cost | Yes | No |

Turning on automatic pause is also limited to administrators. He needs an administrator to select the substitution agent. From then on, he can run checks that cover it himself.